**Where Claude Code reports plugin problems**

A data analyst named Tomás installed a plugin that a colleague recommended. The install went through, the plugin shows up as enabled, and yet none of its features respond. He has been scrolling back through his terminal, hoping to spot a warning he missed.

Claude Code collects these problems in one place. Typing `/plugin` at the Claude Code prompt opens an interactive panel, and that panel has an **Errors** tab. It is the place to look when an installed plugin's skills, hooks, or servers aren't doing anything.

Every entry on the **Errors** tab has two parts: the error message, and a guidance line paired with it. Tomás should read both before he changes any settings. `/plugin` works only inside a running Claude Code session, so he starts one with `claude` rather than typing the command at the shell prompt.